**Access Request: Enabling Claude Opus 5.6 for the Catalog Team**

*To the cloud administrators:* our team wants to generate product descriptions with Claude Opus 5.6 (`claude-opus-5-6`). This ticket lists what we need from you and what we'll do ourselves.

**Which offering.** Claude is available through two Google Cloud offerings. We're asking for Claude Models on Google Cloud (Google managed), the one that Google runs inside Google Cloud's Agent Platform. Please confirm that our Google Cloud project can use Agent Platform, since every call depends on it.

**Which role.** The identity that sends our requests must hold an IAM role containing `aiplatform.endpoints.predict`. Agent Platform User (`roles/aiplatform.user`) is one role that includes this permission, and another role that includes it would serve too. A role isn't enough without a way to sign in, so the same identity needs Google Cloud credentials as well.

**Which project setting.** Claude Opus 5.6 adds a condition of its own. The project must either have data sharing turned on or have zero data retention approved for that model. With neither in place, requests to Claude Opus 5.6 come back with a 403 error. Please tell us which of the two applies to our project.

**What we'll do afterward.** Our first check will be a cURL call, which needs a token:

```bash
gcloud auth login
gcloud auth print-access-token
```

The order matters. The second command relies on the login that belongs to the gcloud CLI itself, so we sign in first. `gcloud init` can take the place of `gcloud auth login`.

If that test returns a 403, we'll reopen this ticket and ask you to look again at the data sharing or zero data retention status for Claude Opus 5.6, because a project lacking both is one cause of that error.